A developer's pull-request helper runs on Claude Sonnet 5 with reasoning switched off. He wants to move it to Claude Sonnet 5.6, where thinking can't be disabled. His current Messages API call in Python:

```python
client.messages.create(
    model="claude-sonnet-5",
    max_tokens=4096,
    thinking={"type": "disabled"},
    output_config={"effort": "high"},
    messages=[{"role": "user", "content": "..."}],
)
```

Migration takes four steps:

1. Send `thinking: {"type": "adaptive"}`, which lets the model decide when and how much to think, or omit the field.
2. Start at `low` effort, the setting for how much the model thinks.
3. Raise `max_tokens` (`maxTokens` in Java and PHP, `MaxTokens` in C# and Go).
4. Handle thinking blocks in responses.

The first three steps produce this request:

```python
client.messages.create(
    model="claude-sonnet-5-6",
    max_tokens=20000,
    thinking={"type": "adaptive"},
    output_config={"effort": "low"},
    messages=[{"role": "user", "content": "..."}],
)
```

The fourth step changes the code that reads the response.